A misspelled `plugin@marketplace` name, a repository that the computer can't fetch, and Artifacts being off (or being on with neither Design nor Slides) are the three things to rule out for one particular symptom in Claude Desktop on third-party (3P). The matching configuration keys for the last item are `artifactsEnabled`, `artifactsDesignEnabled` and `artifactsSlidesEnabled`. The symptom is a design system, the organization's brand and style templates shared as a plugin, that doesn't appear and has no line for its plugin in `main.log`, the log in the app's logs folder.